The Kitty keyboard protocol lets Claude Code match Ctrl shortcuts by key position under a non-Latin layout such as Cyrillic. When the terminal uses the protocol and reports the key's US-layout position, Claude Code matches on that position: with a Russian layout active, Ctrl plus the physical W key triggers `ctrl+w`. A terminal that doesn't report the position leaves Claude Code to match whatever arrives for the keypress. An ASCII control code triggers the Latin shortcut, and a keypress delivered as the Cyrillic character matches no binding.